A network engineer is asked to sign off on agents running shell commands inside the company cluster. His question is simple: out of the box, what can one of those pods reach?

With the `cma-sandboxes` Helm chart for self-hosted Claude Managed Agents sandboxes, the default `egress.mode: publicInternet` permits the public IPv4 internet and cluster DNS. Two network policies do this:

- `cma-sandbox-internet` allows everything outbound except 10/8, 172.16/12, 192.168/16, 100.64/10 and the link-local range that holds the cloud metadata server.
- `cma-sandbox-baseline` allows DNS and, inbound, only the dispatcher, the pod that mounts the environment key.

On `gke` the chart also denies `gke.serviceCIDR`, by default 34.118.224.0/20, the Service range new GKE clusters get, which is public address space. These policies are the whole egress allowance, because the sandbox template turns off the Agent Sandbox controller's own managed policy. They do not govern traffic to the cluster's own nodes.